A recipe assistant links each cited claim to a source card, but the cards are sometimes off by one. The developer keeps two lists, one for recipes preloaded into the chat and one for recipes found by a lookup tool, and numbers each from zero.

The Claude Messages API keeps a single count. Recipes sent as `search_result` content blocks, which hold your own citable content, are identified in citations by `search_result_index`. That 0-based field counts every `search_result` block in the order it appears in the request, whether it sits in a user message or in a tool result.

A pre-fetched recipe in the first user message is therefore `search_result_index: 0`, and one that the tool returns later is `search_result_index: 1`. The fix is to merge both lists into one, in request order, and look up each card by that index.